**Relabeling the trash-can icon**

A designer's mockup for an escape-room puzzle builder puts a trash-can icon beside each agent in the admin list. The developer wiring it up looks for a call that erases an agent and finds none.

Claude Models on Google Cloud (Anthropic managed) lets an agent be archived but not deleted. The icon should trigger this request, and "Archive" is the accurate label:

```
POST /v1/agents/{agent_id}/archive
```

Google Cloud IAM authorizes the route with the `agents.archive` permission. Two predefined roles include it, `roles/claude.user` and `roles/claude.admin`, and roles are granted on the Google Cloud project. `roles/claude.viewer` does not include it, so if the admin list runs under that role, it can display agents while the archive request fails with HTTP 403. The developer should send the request from an identity holding the User or Admin role.